# Decision guide: which Claude Cowork feature fits your campaign work?

**You want a complete brief from a ready-made structure.** Use `/campaign-plan` from the Marketing plugin. It is a starting point built around objective, audience, message and metrics. Its output is a full campaign brief with objectives, audience, messaging, channel strategy, a content calendar and success metrics.

**You need the copy itself.** Choose `/draft-content`, also in the Marketing plugin. It writes drafts of blog posts, social media, email newsletters, landing pages, press releases and case studies, formats them for the channel and includes SEO recommendations.

**You launch campaigns often and want your materials to stay in place.** Create a project from the parent Campaigns folder, which keeps the brief template and brand voice attached.

**You want your own standards applied, by you and by teammates.** Make a custom skill, which is your way of doing the task saved for reuse. Tell Claude your rules, such as brand voice and metrics framework, then ask:

```
Make what we've done in this task so far into a skill called /campaign-brief.
```

Review the skill, and save it if Claude has not done so. Share it so that each campaign owner produces the same brief format.

**You want briefs drafted as new notes arrive.** Set up a scheduled task, either by asking Claude or by opening Scheduled in the sidebar. One example checks Campaigns on weekdays at 9 am for new strategy-notes files, runs `/campaign-brief` on each, and writes the brief and kickoff deck to a subfolder named for the campaign. When the folder is on your computer, the computer must be on and awake with the Claude desktop app open.